Halfway through building a genealogy research assistant, a developer hits a bookkeeping puzzle. The app threw away an empty reply from Claude, a slow records search then produced something new, and the plan was to stack a second answer for that search beside the first.

With async tools on the Claude Messages API, where a slow call gets a `tool_result` with `status: "running"` and its outcome later, a `user` message holds only one result per call. With the reply left out, the new result must go in the message sent last, so the app checks what that message has for the call:

- Nothing: add the result.
- The first running result: replace it if the new result is final, and leave it alone if the new result is running.
- A progress update (a later running result with output): replace it with one block carrying both outputs and the new `status`.